**Q: My sense is that adding guardrails to AI models is never finished, because restrictions just lead to new behaviors. Does Uber's CISO see it that way?**

He does. Philip Martin, Uber's Chief Information Security Officer (CISO), said in an Anthropic interview published October 13, 2026, that "constraints create new behaviors." He ranked understanding emerging patterns as defenders' second priority for securing AI systems, after real-time detection and intervention, and described it as a cycle at Uber. The team looks at trends in model behavior, in many cases with the assistance of LLMs, and discovers behaviors it did not know were possible. It builds safeguards against those behaviors back into the real-time platform. Further behaviors then emerge in response to the constraints, and the team finds those as well.